The operations manager of a landscaping company reads that Claude's mobile restrictions have grown wider. He has already blocked his crew leads from the phone apps, and he asks whether he must now find a second switch and block each of them again.

He does not have to. According to the Claude changelog entry dated Dec 9, 2026, the extension of the mobile access setting for Claude Team and Enterprise plans came with no new setting. Anyone an organization had already blocked from the Claude mobile apps is now covered too, "with no action needed." The crew leads he blocked earlier are therefore also restricted from claude.ai in phone and tablet browsers, from push notifications to the mobile apps, and from Claude Duet voice calls. His existing blocks carry over as they stand.